**Q: So the offer letter from the job-post-builder skill comes out completely filled in and ready to sign?**

No. In the worked example for this skill in Anthropic's Small Business plugin, the letter is based on `offer-letter-template.md` and pre-filled only where data is available. For the made-up hire, `[JOB TITLE]` becomes Senior Product Manager, while `[ANNUAL SALARY]` holds a range with a caution: `USD 160,000–USD 185,000 — confirm exact figure with HR before sending`.

Three placeholders are left blank: `[CANDIDATE FULL NAME]`, `[PROPOSED START DATE]` and `[OFFER EXPIRATION DATE]`. An at-will clause and a legal review disclaimer are both included. The plugin's README also notes that it does not provide legal or HR advice.